**Q: I just cloned anthropics/claude-quickstarts and opened `managed-agents/sentry`. What will `start.sh` actually do when I run it?**

In the Sentry triage quickstart for Claude Managed Agents, `start.sh` does two things in order. It installs Sentry's plugin for Claude Code, or updates it if it is already there, and then it launches the guided setup, which is a Claude Code conversation following the repository's walkthrough.

It also writes a file into the project: `.claude/settings.json`. That file enables the Sentry plugin at project scope. You don't have to create it yourself, because `start.sh` is what writes it.

```bash
cd managed-agents/sentry
./start.sh
```